**Do I have to describe every tweak in the chat, or can I leave feedback on a live artifact itself? I'm on Claude Desktop on 3P.**

You can comment on it. In Claude Desktop on third-party (3P) 20.3155.0 or later, when a live artifact (an interactive page that Claude saves on your device) is open beside its chat or task, click **Comment**. The comment goes into the message box for Claude.

Version 20.10192.0 or later also lets you comment on the live artifact's own page. Claude Desktop then opens the chat or task that the comment goes to. If that task is archived or deleted, your comment starts a new task.